**The `Extension` class in the MCP Python SDK**

`Extension` is the class in the MCP Python SDK (`mcp` 2.3.0) that a Python server uses to add the methods of the MCP Skills extension, the protocol extension through which servers give skills to Claude. It is needed because this SDK ships no skills helper. That differs from the TypeScript SDK, `@modelcontextprotocol/server` 2.5.0, which can serve skills for the developer.